**My code creates a Managed Agents session and then makes a second request to send the first message. Can that be one call?**

Yes. Session creation takes an optional `initial_events` array, whose events are sent at creation and processed in list order. That merges the create step and the first send. In the Python SDK:

```python
session = client.beta.sessions.create(
    agent=AGENT_ID,
    environment_id=ENVIRONMENT_ID,
    initial_events=[
        {"type": "user.message", "content": [{"type": "text", "text": "Review the auth module."}]},
    ],
)
```

The array accepts only `user.message` and `user.define_outcome` events, up to 50. With a non-empty list, the session is created directly in `running` and never passes through `idle`, so check `status` on the create response instead of waiting for an `idle` to `running` transition.